A legal operations lead evaluating tools for her department asks why the timeline builder stops for a mandatory privilege question when a notice at the top might do. The `/chronology` skill in Anthropic's claude-for-legal repository gives its own reasoning: "a warning gets read once and forgotten."

The skill uses a gate instead. Claude will not extract until the user selects a posture (all sources cleared, mixed or unscreened, or abort), and that selection is written into the chronology header. According to the skill, a gate forces the posture decision into the record. As a result, every chronology file carries its own provenance, and anyone who reads it later knows whether the entries were derived from privilege-screened material.